`read_network` and `read_console` are diagnostic aids in the browser use tool (`browser_toolset_20260801`) on the Claude API. With these optional members enabled, Claude can find the failed request behind a spinner or the script error behind an unresponsive button without taking screenshot after screenshot. The entries are controlled by the page and often include secrets, such as tokens in request URLs. Your executor, the application code that runs each call, should redact credential-like values you don't want in Claude's context and truncate very long entries before it returns them.